**We stored a password for our ticketing system as a credential in a Claude Tag Bundle. I assume I still have to allowlist the hostname too?**

No. Requests that a credential matches need no domain entry, so those requests don't require a separate allow rule. Choose by what the service demands. When it needs a key or password, add a credential to the Bundle. When it needs none, as with an open status API, add a domain entry, which allows or blocks Claude's network requests to the hosts that it names. Domain entries can be managed through the Claude Tag API, a beta that only Claude Enterprise organizations can use.